A holding company's IT consultant looks after two subsidiaries, each with its own Claude organization, and wants one answer showing which of them spends more per active user. Analytics chat can't produce that side-by-side view. In this Enterprise plan feature, where Claude answers plain-language usage questions, results are always scoped to the organization that the person is signed into, and cross-organization comparisons aren't available. When she asks "What's our cost per active user?", the answer describes only the current organization. Comparisons within that organization remain possible, such as "Show me spend by group" or a comparison against a prior period. Access requires the same permissions as the rest of the analytics dashboard.